Running agents safely at scale calls for organizational controls, and building those controls was one task that Anthropic's October 21, 2026 announcement assigned to a new group at its partner HCLTech. The same group would train the workforces of HCLTech's clients and help engineering teams take up AI-native practices. That group was HCLTech's Anthropic Center of Excellence.